Two engineers at a regional bakery chain disagree about their flour-ordering agent. One wants its tools on the company's own servers, and the other sees no reason for that, since the agent only talks to one supplier's ordering host.

On Claude Managed Agents (beta), the sandbox is where an agent's tools run. Anthropic recommends a cloud sandbox unless the tools must run on infrastructure you control, which is the case for a self-hosted sandbox. Nothing forces that here, so cloud fits.

They then set the environment's `networking.type` to `limited` and put only the supplier's host in `allowed_hosts`. They include `networking` in every environment create request, because a request that omits it might get `unrestricted`. These network settings apply to cloud environments; had the team gone self-hosted, the equivalent limits would belong in its own firewall.